An operations lead sets up timed checks in a Claude Code session, then closes her laptop for a train ride. She has been recreating those checks from notes every time she reopens a session, and on the train she wishes she could manage the session from her phone.

Claude Code 2.1.110, released April 15, 2026, helped with each. The `--resume` and `--continue` flags began bringing back scheduled tasks, provided the tasks had not expired:

```bash
claude --continue
```

The revival covered only unexpired tasks. The release also made three commands work from Remote Control clients, which are the mobile and web clients for a session: `/context`, `/exit`, and `/reload-plugins`. With Remote Control, she could run any of the three away from her terminal.